**How to add examples, grade outputs and iterate in the Anthropic Console**

These steps use features that Anthropic announced on October 14, 2024. At that date, the prompt improver, example management and ideal outputs were available to every Anthropic Console user.

**Step 1: Set up examples in the Workbench.** The Workbench holds multi-shot examples (several sample cases attached to one prompt) in a structured format. Add new ones as clear input/output pairs, or edit the ones already there to refine response quality. A prompt with no examples can use Claude-driven example generation, in which Claude creates synthetic example inputs and drafts outputs for them.

**Step 2: Run the prompt improver.** Claude produces a refined version of the prompt.

**Step 3: Test the new prompt.** The prompt evaluator runs a prompt under various scenarios. In the Evaluations tab, the "ideal output" column is optional. It helps you grade model outputs consistently on a 5-point scale, which supports benchmarking and improving the prompt.

**Step 4: Report what still fails.** Go back to the prompt improver and tell Claude what is and is not working. Test again, and repeat until the result satisfies you.

**Step 5: Request other changes if needed.** The improver accepts arbitrary requests and applies them to both the prompt and its examples. One such request is to switch from XML-formatted outputs to JSON-formatted outputs.